**Is there a method for picking `task_budget.total`, or does everyone just guess?**

There is a method, and it starts with measurement. For Claude task budgets (Messages API beta, header `task-budgets-2026-03-13`, supported models such as Claude Opus 5.6):

1. Run a representative sample of your tasks with no `task_budget` set.
2. Record the total tokens Claude spends on each task.
3. Take the 99th percentile of those totals as the starting budget.
4. Watch how Claude's behavior changes, then move the budget up or down.

This anchors the number to your actual task-length distribution instead of a guess or a fixed default. The API rejects totals under 20,000 tokens with a 400 error, so that is the floor even for light workloads.